No exception was raised, so the setup script for a laundromat chain's customer-service bot printed "key OK". Its developer had wrapped the key check in `try`/`except` and never looked at what came back.

When the Claude Platform Admin API validates a customer-managed encryption key (CMEK), the verdict is in the response fields. The Python SDK exposes them as `validation.status` and `validation.error`:

```python
import anthropic

client = anthropic.Anthropic()

validation = client.organization.external_keys.validate("ekey_<id>")

print(f"status: {validation.status}")
print(f"error: {validation.error}")
```

Here `ekey_<id>` is the external key ID returned when the key was created. A key that passes produces `{ "type": "external_key_validation", "status": "success", "error": null }`. When `status` is `failure`, `error` explains why. The script should therefore branch on `status` and print `error` on failure, since the next step, attaching the key to a workspace, can't be undone.